**A colleague told me the Sentry plugin for Claude Code can also deal with bugs in pull requests, and that it fixes them as well as analyzing them. Is she right?**

She is, going by the plugin's listing in the Claude plugin marketplace. The Sentry plugin for Claude Code includes a skill named sentry-code-review, and the listing says that this skill "automatically analyzes and fixes detected bugs in GitHub Pull Requests." The claim covers both steps, analysis and repair, and GitHub is the platform it names. The skill sits alongside the plugin's `/seer` and `/getIssues [projectName]` commands, which are used to query error data and retrieve issues.